An `invalid_tool_input` error code inside a 200 response can mean that Claude sent a regex pattern that was too long while looking for tools. Patterns stop at 200 characters, so one of 250 characters is over the line. The allowance is larger for BM25 queries, whose maximum is 500 characters. Which number applies depends on the variant of the tool search tool that the Claude API request includes, regex or BM25.